**A teammate says my handler is unsafe because it grabs a token and resumes after every `server_timeout`. Are they right?**

They are, because not every such response comes with a token. `server_timeout` is the Claude Messages API stop reason for a request that enabled Resumable Messages (beta) and was ended at or before the server timeout. Before resuming, read the `type` inside `stop_details.resumption`:

- When it is `available`, resume the turn with the token held in that same object.
- With any other `type`, you're in the no-token case, which Resumable Messages troubleshooting covers under "The response has no token."

Match on `available` and send all remaining types down the second path. Either way, treat the timed-out response as truncated, since `content` contains only the complete blocks.